**Does a multi-turn chat history with old assistant replies in it count as prefill on Claude Mythos Preview? I don't want to trip an error.**

No. On the Claude API, prefill means a partial assistant message placed as the last turn so that Claude continues writing from it. Claude Mythos Preview and Claude 4.6 and later models don't support that pattern, and a request built that way returns a 400 error. Assistant messages at earlier points in the conversation are unaffected, so your stored history of previous replies can stay exactly as it is. What matters is the final turn: if it's unfinished assistant text for Claude to complete, these models refuse the request. Claude models released before the 4.6 generation continue to accept prefills.